**Our designer is asking how many consent screens are in the Continue with Claude flow for connectors, and who owns each.**

There are two, with different owners. Claude's approval page is Claude's: the person approves your sign-in request there, the one you send to `auth.claude.com` to learn who they are. The permission screen is yours: it's the page where a person allows an OAuth client, such as Claude, to access their account with you. One doesn't replace the other. Having your own permission screen is a prerequisite, so it needs to exist before you build sign-up from your connector. Signing in with Claude is a Beta Service, and its behavior can change during the beta.